**Engineer's log: bringing up EFS on our Google Cloud project**

We serve Claude to our customers through Claude Models on Google Cloud (Google managed) and are adopting Enterprise Frontier Safeguards (EFS), the beta (Preview on Google Cloud) that keeps retained prompts and responses in our bucket.

*Entry 1.* The `us` bucket shows `active`, and Google's data retention and sharing settings are off. In the Verification Portal I went to **Programs**, opened **Enterprise Frontier Safeguards**, and switched on the project that calls Claude under **Google Cloud projects**. Had it been absent from that list, the next move was a message to our Anthropic account team.

*Entry 2.* Anthropic's side is on, so I asked the account team to have Google enroll the project. Nothing more to enable until they confirm.

*Entry 3.* Confirmation arrived. I turned on `aiplatform.googleapis.com`, enabled `claude-fable-5-2` in Model Garden, and set a 15-minute timer, the required wait before sending requests.

*Entry 4.* I created the first end customer's user profile, saw its EFS status at `active`, and sent a test request. It failed with `storage_not_approved`. That error means checking that the request names an active profile, and mine did. A new profile may need a minute or longer to reach Google Cloud, so I waited.

*Entry 5.* The second test went through. A new file is expected within a few minutes, so I listed the bucket:

```bash
gcloud storage ls --long --recursive gs://YOUR_BUCKET_US/slab/
```

The file was there, which clears this end customer for real traffic.

*Note for the team.* I never hit `storage_bucket_required`. Whoever does should check two things: that the bucket for the request's region is active, and that EFS was turned on for the project.